A backend engineer is filling in a routing table for her company's HTTP client wrapper. Each row needs a method and a path, and she has reached the row for "fetch one group from our Anthropic organization".

The row belongs to Get RBAC Group, an endpoint of the Claude API that returns one RBAC Group by ID. Its method is GET and its path is:

```
GET /v1/organizations/rbac_groups/{rbac_group_id}
```

Against the host `https://api.anthropic.com`, the full address becomes `https://api.anthropic.com/v1/organizations/rbac_groups/` followed by the group's ID. Two notes are worth adding to the row. The endpoint is listed among the beta organization endpoints of the Claude API reference, and it works only for Claude Enterprise organizations, as does the rest of the RBAC Groups API.